**Desktop managed settings replaced on Windows**

Some of Claude Desktop's managed settings can be replaced on a Windows computer in a third-party (3P) deployment, and two places can do it. One is `managed-settings.json`. The other, after v7.37095.0 of 2026-11-24 altered how Claude Code outside WSL reads it, is the registry key `HKLM\SOFTWARE\Policies\ClaudeCode`. The usual prevention is `"parentSettingsBehavior": "merge"` in whichever of the two exist. Edits to the registry key call for care, since invalid JSON there keeps Claude Code from starting.